**Claude treats your server and the sandbox as one place**

An agent using `claude-sonnet-5-6` has a Bash tool that the developer runs on their own server, plus the Claude API code execution tool. Occasionally it may send a command to the wrong one, or behave as though both share state. They are separate machines: code execution runs in Anthropic's sandboxed container, while the Bash tool runs wherever the developer hosts it. Clarifying instructions in the system prompt are the remedy for this arrangement, which is called a multicomputer environment.